**Turning on async tools when creating a session in Go**

A Go developer who wants async tools in a new Claude Managed Agents session declares that choice in the session's creation parameters. The "enabled" state is expressed as an empty struct, `&anthropic.BetaManagedAgentsSessionAsyncToolsEnabledParams{}`, assigned to `OfEnabled` in a union value. That union is then given to the `AsyncTools` field of `anthropic.BetaSessionNewParams`, one of the SDK's beta types, next to the IDs of an existing agent and environment.

```go
asyncTools := anthropic.BetaManagedAgentsSessionAsyncToolsParamsUnion{
    OfEnabled: &anthropic.BetaManagedAgentsSessionAsyncToolsEnabledParams{},
}
session, err := client.Beta.Sessions.New(ctx, anthropic.BetaSessionNewParams{
    Agent:         anthropic.BetaSessionNewParamsAgentUnion{OfString: anthropic.String(agent.ID)},
    EnvironmentID: environment.ID,
    AsyncTools:    asyncTools,
})
if err != nil {
    panic(err)
}
```